**Two faults in one request, one code in the response**

A request can be wrong in more than one way: say its credential is incorrect and the customer it tries to bill has no link either. The Claude API's `403` then carries one of two codes, and it may be either. For this reason a diagnosis shouldn't stop at the code received; if its causes explain nothing, the other code's causes come next. The codes to handle jointly in Claude Platform OAuth linked billing (beta) are `user_profile_not_billable` and `user_profile_billing_not_authorized`.